CMEK access on Claude Platform doesn't depend on Enterprise Frontier Safeguards (EFS), which is in beta. CMEK stands for customer-managed key, a key held in your own key management service that Anthropic uses to encrypt your data. An organization that uses EFS gets access by following the "Get access" part of the EFS setup on Claude Platform. An organization without EFS can contact its Anthropic account team, and it can also apply for Enterprise Data Controls.